**Q: Why does my 401 error in the Claude add-in suggest signing out, when my coworker's only says to retry and contact the admin?**

Claude for M365 adjusts the advice to the sign-in. On an LLM gateway, Microsoft Foundry, or Vertex AI configured with `gcp_base_url`, the 401 message continues by telling you to try again and to contact the administrator. The suggestion to sign out and back in is added only where a fresh sign-in can bring a new token or key, as with Microsoft Entra ID or Google sign-in. Outlook has one more variation: a sentence about which models Outlook needs can replace the try-again sentence. Before following the sign-out advice, have the token and configuration checked, since logging out deletes saved Outlook conversations.